**Q: Can I just forward Claude Tag's review findings and act on them without looking?**

Read them first. Findings from a Claude Tag document review in Slack should be read before you act on them, and how closely you read should be in proportion to what's at stake. The more that depends on a finding, the more attention it deserves.

If a particular finding needs checking, reply in the same thread and ask Claude to show its work. You can also make checking easier from the start by asking, in the original `@Claude` message, for the section of the document that each call was based on. Then you can open what Claude read and confirm the finding yourself.